"One more prompt edit should do it," says the developer of a Claude-powered 3D-printer troubleshooting bot. He added solid notes on nozzle clogs, then bed adhesion, then stringing. Each edit looked right, and each time the test score stayed within the spread he sees from chance alone.

He is running the `/claude-api hillclimb` workflow, which improves a Claude-powered app in rounds against a fixed eval. His pattern is its stall signal: two or three consecutive rounds where changes that should have helped leave the test score inside the noise band. Once the easy content gaps are filled, the failures that remain increasingly come from the grader, the harness that runs the eval, the structure of the artifact being tuned, or plain variance. Another content edit can't move those. The next step is to stop editing content and spend one round sorting the leftover failures by root cause.